When a mail plugin adds markup to an email being written in Zoom Mail, such as a pre-built template or a dynamic signature, it cannot send arbitrary HTML. The markup travels in the `html` field of the Zoom Apps SDK call shown here, next to the comment that states the rule:

```javascript
// Insert content into mail editor (must comply with Tiptap HTML specs)
await sdk.insertContentToMailActiveEditor({
  html: '<p>This content will be inserted into the email body.</p>'
});
```

Under the limitation "HTML in editor", the Zoom plugin's `zmail-sdk.md` reference in anthropics/knowledge-work-plugins names the standard that the content has to meet: the Tiptap specifications.